An insurance broker has two clients called Chris Lee. When she asks for a meeting to be logged, she wants to be able to tell which Chris is meant before anything is attached to the wrong person.

The `crm-autopilot` skill in Anthropic's Small Business plugin reads HubSpot contact fields with this in mind. Its reference file, `hubspot-fields.md`, says that `firstname`, `lastname` and `company` are displayed to the user during ambiguity resolution, meaning the step where it isn't clear which record is the right one. Seeing the company next to each name gives the broker a way to separate her two clients.

A different field handles the linking. The skill reads each contact's `hs_object_id` and uses it to associate that contact with deals and with activities, such as the logged meeting.